The `/client-comms-log` skill, part of Anthropic's legal-clinic plugin for law school clinics in the claude-for-legal repository, works alongside `/status client`. That command produces a client-facing status summary of a case. When such a summary is produced, the guidance in `/client-comms-log` is to offer to log it in the case's communications log. The reason the skill gives is that these summaries often go to clients. The step is an offer to the user, and the skill shows any formatted entry for confirmation before writing it.